When an end customer loses approval for Enterprise Frontier Safeguards (EFS) or chooses to leave it, storage and review of their retained requests pass to Amazon. The platform serving them Claude on Amazon Bedrock makes the change in a set order. It begins by sending the customer's requests without a project, since calls that keep naming the project after the switch can return a 400 error. It then repeats the enrollment command with `--opt-in disabled`:

```bash
aws bedrock put-trusted-access-program-project-enrollment \
  --program-identifier anthropic-efs \
  --project-identifier "$PROJECT_ID" \
  --opt-in disabled \
  --region us-east-1
```